**Switch to policy view in the AWS KMS console**

**Switch to policy view** is an option to click, when it is shown, on the **Key policy** tab of a key in the AWS KMS console (https://console.aws.amazon.com/kms). For an existing key used as an Anthropic customer-managed encryption key (CMEK), it comes between opening that tab and clicking **Edit**. If the option is absent, go straight to **Edit**. Then overwrite the JSON with the new key policy and click **Save changes**.